To be sure the right Claude account gets used when entering another app from that app's website, look at the email address at the bottom of the approval page and click "Switch account" if you want a different one. Read the app's request next, then click "Authorize." You're sent back to the app, where its own sign-up steps may remain. Claude may ask you to log in before any of this. The beta process begins from a button on the app's site reading "Sign in with Claude" or "Continue with Claude," where the app offers one.